Streaming from the Claude API lets an application's server act as a relay. Claude sends the generated text in chunks, and the server can pass each chunk on to its client application the moment it arrives, without waiting for the rest. On the user's screen, the reply builds up word by word while Claude is still generating the remainder.